`unsupported_content_type` is the error code that the Claude API's web fetch tool returns when the fetched resource has a content type it does not support. Text, HTML and PDF are supported. The supported set can grow without notice, so an application should not count on this error as a way to keep other content types out.